A nurse investigator has spotted a billing pattern that recurs across many providers, but she can't reduce it to a database query, and she can't point to a published rule behind it. She assumes the observation will simply be dropped.

In the propose-detectors step of the fraud-detection skill in Anthropic's anthropics/healthcare repository, it has another path. A candidate that fails gate 1, determinism (being expressible as a SQL predicate with no LLM needed), or gate 2, citation (naming a public rule or table), but is a real recurring pattern becomes an adjudicate-time check instead of a deterministic detector.

An adjudicate-time check is a markdown file in `$CLAUDE_HEALTHCARE_DATA/fraud-detection/checks/`, which the skill's adjudicate and synthesize prompts read. PROPOSE-DETECTORS.md describes this route for failures of gate 1 or 2, and it applies when the pattern is real and recurring.